**Q: My understanding is that when I type a password into Claude Duet's sign-in form, the model isn't supposed to see it at all. Is that right?**

Yes, that is the design Anthropic describes. The sign-in form in the Claude app encrypts the password on your device with a single-use key, and that key exists only on Anthropic's secure cloud browser machine, for that one use. The encrypted password is passed unopened to the browser, which types it into the site. Anthropic says the form is designed so the model doesn't see the password and can't save or repeat it.